**Q: Should I format the `traceparent` string myself for Claude API requests? We aren't using Anthropic's SDK in this Python job.**

There's no need to assemble it by hand. OpenTelemetry's `TraceContextTextMapPropagator` does it, and it is the class to use for propagating trace context to the Claude API when the Anthropic SDK isn't involved. Import it from `opentelemetry.trace.propagation.tracecontext`, instantiate it and call `inject` on the dict of headers you are about to send:

```python
from opentelemetry.trace.propagation.tracecontext import TraceContextTextMapPropagator

TraceContextTextMapPropagator().inject(headers)  # adds traceparent for the active span
```

The call writes the `traceparent` of the active span into `headers`, the same dict that carries `x-api-key`, `anthropic-version` and `content-type`. That header connects the Claude API spans to your own trace.